**Code review flagged my `fell_back` check**

*My reviewer rejected this Python line for Claude API server-side fallback (beta) and didn't say why: `fell_back = any(b["type"] == "fallback" for b in resp["content"])`.*

The check misses sticky routing. After a fallback model answers, later requests in that conversation that set `fallbacks` go straight to it. Those turns have no `fallback` block, the same as turns that your requested model answered.

`usage.iterations` separates the two cases. When the requested model answered, there is no `fallback_message` entry. When sticky routing served the turn, there is a `fallback_message` entry and no entry for the requested model.

```python
iterations = resp["usage"].get("iterations") or []
fallback_ran = any(i["type"] == "fallback_message" for i in iterations)
produced_by = resp["model"]
```

The top-level `model` names the model that produced the returned message.